**New to this: doesn't the API hold my cache for me while a `wait` call is pending?**

No. With async tools on the Claude Messages API, Claude calls the wait tool when it has nothing to do until a slow result arrives, and your application leaves that call unanswered. No request or connection is open meanwhile, and a wait that runs longer than the prompt cache's lifetime loses the cache.

You can keep it alive yourself. Take the previous request, meaning the one that Claude answered with the wait call, and send it again with `max_tokens: 0` before the cache expires. Some requests can't use `max_tokens: 0`, so confirm in the prompt caching guidance that yours is eligible before depending on this.